A repeated "this session isn't eligible" notice in Claude Code auto mode, on a connection with neither a gateway nor a proxy, points to availability. The server probably doesn't yet perform classifier checks for that platform, region, or credential, because whether a platform or region runs them depends on that platform's rollout. Support or a company admin can confirm this, and the problem can also be reported from Claude Code using the `/feedback` command.